Months into a language port, a director asks Olu which checks the team skipped, when, and who agreed. Olu would like a single place that answers all three questions.

The deviation log in Anthropic's Claude Code Migration Kit serves that purpose. It is section 7 of the rulebook template, `templates/RULEBOOK.md`, and every departure from the documented process gets one line there: skipped passes, waived checks and untriggered defaults. Each line carries a `DEV-001`-style ID, a date, what was skipped or waived, and who sanctioned it. The template supplies the table with a placeholder row:

```
| ID | Date | Deviation | Sanctioned by |
|---|---|---|---|
| DEV-001 | [date] | [e.g., Step 3 per-file review pass skipped — budget] | [who] |
```

Olu replaces the placeholders and adds one row for each departure.